Brendon Geils, CEO of Athena Intelligence, noted in Anthropic's case study that Claude makes professional-grade decisions about conflicting data sources, incomplete information and when to ask for clarification. He said it explains its reasoning at every step, which is critical for audit, compliance and legal work. Geils also stated: "Anthropic's commitment to responsible AI aligns with our regulated customers' requirements and builds confidence among compliance teams." He spoke of Claude generally, at a time when Athena's workflows ran on models including Sonnet 4.5 and Opus 4.6.